**Billing in the Managed Agents TypeScript MCP server**

The TypeScript MCP server in the anthropics/claude-quickstarts repository (`managed-agents/mcp-server-typescript`) lets Claude Desktop, Claude Code or claude.ai start and chat with Claude Managed Agents as if they were tools. Its usage bills to the Anthropic credentials in the server config, not to the chat user's account. The quickstart describes this as the point of the design: non-technical users can work with agents without holding keys. It advises sizing the workspace limits accordingly, and it names an agent-level session budget as the other lever for controlling spend.